**RAG results in "Classification with Claude"**

Retrieval-augmented generation (RAG), which adds similar labeled training tickets to the prompt, raised accuracy from about 70% to 94% in the Claude Cookbook guide "Classification with Claude". The task was sorting insurance support tickets into 10 categories with Claude Haiku 5.5 (`claude-haiku-5-5`), measured on a test set of 68 tickets. Most categories reached perfect or near-perfect accuracy. A few errors remained, which suggested that some edge cases stay ambiguous even when relevant examples are present.